A clean response from an older model does not prove that the history survived a downgrade intact. As of 2026-09-03, a downgrade combined with an edit returned 200 on the Claude API in both `prefix_mismatch_behavior` modes, `"error"` and `"drop_block"`. Testing preserved thinking across such a switch means continuing the conversation past the older model's turns, because the edit that came with the downgrade is reported only on the next Claude Fable 5.1 turn. A test that stops at the downgraded request misses it.